**Moving SSH session worktrees out of the project folder**

Claude Desktop SSH sessions put their git worktrees in `<project-root>/.claude/worktrees/` on the remote machine by default. From Claude Desktop v1.44121.0 onward, a different remote folder can be used, and the Claude Code setting for it is `worktree.location`, for example `{"worktree": {"location": "~/worktrees"}}`. It won't relocate worktrees made by background sessions, isolated subagents, `EnterWorktree`, or `--worktree`, because the desktop app is the sole reader of this key.